Where Cowork runs decides whether Anthropic's Business Associate Agreement (BAA) can apply to it in Claude Enterprise. The cloud version is excluded. The desktop version becomes eligible after the Primary Owner applies the HIPAA configuration to local-mode Cowork and Claude Code, and enabling HIPAA for the organization is not enough by itself. The eligible surface is Cowork in Claude Desktop.